An online shop owner let Claude sign in to her shipping account on Monday to check some deliveries. On Wednesday she starts a similar browser task and is asked to approve the same login again. She wonders whether something broke.

Nothing is broken. 1Password for Claude, which lets Claude use logins stored in 1Password during browser tasks, approves credential use per task. Access is scoped to the current task and ends when that task is complete. Monday's approval ended with Monday's task, so Wednesday's task needs its own. As a result, Claude never has standing access to her 1Password vault. She reviews the requested item, approves, swaps, or denies it, and confirms with biometrics.

1Password for Claude is in beta for paid plans (Pro, Max, Ultra, Team, Enterprise) on Claude Desktop for macOS and requires Claude in Chrome.